The first 30 days, including what a security team should measure during them, were the focus of the actionable takeaways Anthropic promised in one of its webinars on using Claude for cyber defense. That webinar was scheduled for January 27, 2027, from 9:00 to 9:45 AM PT, and is called "Best Practices for Government: Cyber Defense and Incident Response with Claude."